**"Cannot read this as an image" in Claude Code**

`Cannot read this as an image` is the error that Claude Code's Read tool returns when the path it reads as an image is a pipe or a device rather than a regular file and keeps sending data. Read stops once more than 128 MB has arrived:

```text
Cannot read this as an image: <path> is a pipe or a device, not a regular file, and it sent more than 128MB without ending.
```

Point Claude at a regular image file instead.